**Q: Checking my reading: Clinical Trial Forecast's "winner's-curse gap" is what successful simulated trials show minus the true median effect?**

Yes. The `sim_finalize.md` prompt of this anthropics/life-sciences skill defines the winner's-curse gap as the observed effect conditional on success minus the true median effect. A related metric uses a different set of runs: the most likely observed outcome band is the central 50% of the observed effect over all simulations, not only the successful ones. The gap also has a figure, `winners_curse.png`, which overlays the distribution of the true effect across all iterations with the observed effect conditional on success and annotates the gap between the two medians.